Two nurses are arranging an anniversary weekend on a modest budget. A friend mentioned that hotels sometimes keep certain prices and bundles for guests who reserve with them personally, and the couple wonder how to get at those offers while planning in Claude.

The DirectBooker plugin, found in the Claude marketplace, presents itself as a route to them. Its listing says the plugin can "unlock member prices and special packages available only when you book directly." The condition is part of the claim: these offers depend on booking direct, which with DirectBooker means completing the reservation on the hotel's official website. DirectBooker's broader pitch is that direct booking brings better rates and better service, and its listing closes with "Direct is best. Better rates, better service, better travel." Those are DirectBooker's own statements about the value of reserving with the hotel.